**`bridge.claudeusercontent.com` and organization IP allowlists**

`bridge.claudeusercontent.com` is the WebSocket bridge that Claude Code uses to connect to the Claude in Chrome extension. For an organization with IP allowlisting enabled for Claude, Anthropic compares each connection to this host against the allowlist, using the address from which the connection arrives. A proxy that sends this host's traffic out through an unlisted address leaves Claude Code unable to connect to the extension, although the rest of Claude Code keeps working.